Every turn can fail on a self-hosted Claude Managed Agents server that keeps the default `anthropic` provider and reaches a model gateway through `ANTHROPIC_BASE_URL`. One possible cause is that the gateway refuses the field or header used for server-side fallback. When that rejection is what breaks the turns, edit the server's settings file so that `inference.model_fallback` is `false`.